# Migration ledger: kept, added and lost in a move to `self_hosted`

A switch from a cloud environment (Anthropic runs the sandbox) to a self-hosted sandbox (you run it) leaves the agent itself alone in Claude Managed Agents, which is in beta under the header `managed-agents-2026-04-01`. The model, prompt and tools are set on the agent rather than on the environment. You therefore keep the agent, create an environment of the `self_hosted` kind, and point new sessions and deployments at that environment's ID.

Everything else falls into one of three groups.

| Kept | Added | Lost |
| --- | --- | --- |
| The agent definition | A `self_hosted` environment | `file` and `github_repository` session resources |
| Your application's credentials: an API key, AWS credentials, or Google Cloud credentials | An environment key, generated in the Claude Console | Repository skill discovery |
| Your skills | A worker that you run | Environment variable credentials in vaults |
| Your MCP servers | | The cloud sandbox's preinstalled runtimes and packages |
| Your memory stores | | |

The worker in the middle column is the program that executes the agent's bash and file tool calls on your machines and sends each result back.

Two entries change on Claude Platform on AWS and Claude Models on Google Cloud (Anthropic managed). Memory stores leave the "Kept" column, because they don't carry over on those platforms. The environment key leaves the "Added" column, because the worker there doesn't use one.

Skills appear in the first column while repository skill discovery appears in the third. These are separate entries: your skills survive the switch, and the discovery feature stops working.